The `prompts` field of `ServerCapabilities` in the Model Context Protocol (MCP) 2026-07-28 schema is present if the server offers any prompt templates. An empty object declares minimum baseline support. The field has one optional boolean, `listChanged`, which says whether the server supports notifications for changes to the prompt list.

Baseline:

```json
{ "prompts": {} }
```

With list change notifications:

```json
{ "prompts": { "listChanged": true } }
```